**Finding out where a vault secret is substituted**

To learn whether a Managed Agents vault credential's secret value replaces its placeholder in request header values, in the request body, or in both, a client of the beta Claude API reads two booleans. The answer for header values of the outbound request is in `header`, and the answer for its body is in `body`. Neither field is marked optional. The object that reports them is `BetaManagedAgentsInjectionLocationResponse`.